**`min_fallback_length` and the tags-first order**

`extract_plan_from_messages`, `extract_plan_from_write_tool` and `extract_plan_from_claude_dir` are Python helpers in the Claude Cookbook chief of staff notebook (September 2025), which pulls plan-mode output from a Claude Agent SDK agent. Each first calls `extract_plan_from_xml`, which returns text inside `<plan>` tags when it exceeds 200 characters. Failing that, raw content is accepted only when longer than `min_fallback_length`, 500 characters by default. Anything shorter gives `(None, None)`.

```python
plan = extract_plan_from_xml(combined_text)
if plan:
    return plan, "message stream"
if len(combined_text.strip()) > min_fallback_length:
    return combined_text.strip(), "full message content (fallback)"
return None, None
```